An application built on the Claude Agent SDK for TypeScript may need to show a user their earlier sessions, or to fetch details about one of them. For the overview with light metadata, the function is `listSessions()`, which arrived in version 0.2.53 and could be paged with the `offset` option starting in 0.2.75. When the session ID is already known and only that session's metadata is wanted, the function is `getSessionInfo`, added in 0.2.75 with this signature:

```ts
getSessionInfo(sessionId, opts?)
```